**How to build trust in Claude's work: practices from the Claude SMB Tour**

Owners at Anthropic's Claude SMB Tour workshops used AI for important work and worried about its accuracy. That was the second lesson that Lina Ochman, Head of U.S. SMB at Anthropic, drew in her article of September 10, 2026. The steps below follow the practices she reported.

1. **Treat Claude as a new employee at first.** This idea resonated most with owners. Confidence is built over time, and more work can be delegated as Claude gains context on the business.

2. **Ask it to separate assumptions from knowledge.** Rick Smith, owner of Broadcast Blinds, prompts Claude to flag when it is assuming versus knowing.

3. **Check the method behind a number.** Tony Severino, a Chicago-area painting contractor in business for himself since 1984, has Claude read PDF blueprints floor by floor to help prepare bids. On an early bid he caught it applying a floor-area multiplier instead of real wall measurements. He now tells Claude, "show me your work."

4. **Keep a person in the driver's seat.** Ochman observed that the owners furthest along do this deliberately. New hires at KBSO Consulting, a women-led, 40-person engineering firm in Indianapolis, review every Claude-generated summary as on-the-job training. A husband-and-wife branding agency in New Jersey automated its proposal-to-contract flow but left a human "send" on each prospecting email. HireEffect, a 20-person Dallas back-office firm that handles clients' payroll data, built PII (personally identifiable information) redaction and a registry of every Claude workflow before rolling it out to staff.

5. **Study discernment.** AI Fluency for Small Businesses, the course Anthropic created with PayPal and released alongside Claude for Small Business, gives tactical guidance on evaluating outputs. Its focus is the workflows, tools and broader needs of small business owners.